**Questions and answers: recurring work with Claude Fable 5 in Claude Cowork**

These answers reflect Anthropic's July 16, 2026 guide to Claude Fable 5 in Claude Cowork, its agentic AI system for knowledge work.

*Where does scheduling fit in delegation?*
The guide treats delegating as giving Claude a decision the user would normally make. Timing is one of three things to delegate, alongside the approach and the procedure.

*How is a recurring task created?*
The user describes the result wanted, for instance "I want to start every Monday knowing what changed in the pipeline and what needs a decision." Claude builds the schedule and makes the request a recurring task.

*Can a one-time job become a repeating one?*
Yes. Claude can save the procedure as a skill, which teaches it a method that a team uses, and schedule it to run through tools that are already connected.

*Do scheduled tasks affect usage?*
They count toward the usage limit. Anthropic advises reviewing them occasionally and switching off any that are no longer needed. Long conversations may also consume more usage, since Claude rereads the entire conversation with each new message, so a new task is best begun in a fresh conversation.

*How well does the model use saved instructions?*
Anthropic reported finding that Claude Fable 5 follows standing instructions more closely than earlier models and is better at drawing on saved material when it is needed.

*Should skills written for earlier models be kept unchanged?*
They deserve a review. Such skills and memory files often hold corrections that an older model required, and those corrections can constrain a newer one. Anthropic's suggested audit prompt for Claude Fable 5 is: "Go through my skills and saved memory. Which still fit, and which were written for an older model?"